# Finding out how much each chat project is used

An administrator who wants per-project activity figures for an organization's Claude chat projects, such as messages sent and distinct users, can get them from the Claude API. Access requires a Claude Enterprise plan and an API key that has the `read:analytics` scope. With both in place, the administrator sends a GET request to `https://api.anthropic.com/v1/organizations/analytics/apps/chat/projects`. This endpoint is named Get Chat Project Usage.